# Timeline: How Quickly Duvo's Reported Results Arrived

Duvo is a startup whose AI agents, built entirely on Claude, run operations processes for large retailers and consumer goods companies. Anthropic's case study attaches a time span to several results, ordered here from shortest to longest. The spans measure different things and are not stages of one project.

**Within days.** Duvo reached production deployment within days of adopting the Claude Agent SDK, the set of tools for building agents on top of Claude Code that Duvo uses to orchestrate across workflows. Every API call runs under Anthropic's Zero Data Retention mode.

**First week.** Rohlik Group, described as Europe's leading online grocer with more than €1.5 billion in revenue, tracks thousands of commodity-linked SKUs (stock-keeping units) across five markets. It had done so quarterly at best, often not at all. Continuous price monitoring and automated supplier outreach across 120+ SKUs and 15+ suppliers produced €1.45M in annualized savings.

**Two weeks.** Supply chain planning moved Rohlik's product availability from 78% to 93%. In other Rohlik workflows, reported without a time span, promotional setup dropped 65-70%, supplier onboarding chasing fell 50-70%, and inbound delivery confirmations went from 52% to 90%, covering every supplier daily.

**Eight weeks.** This is Duvo's average from first conversation to production deployment with measured savings. Duvo's team also estimates that 40% of team capacity is freed up on average across enterprise procurement, supply chain, and retail operations by reducing manual work.

**Three months.** Rohlik's annualized savings reached €2.8M+, from processes that had never been systematically run. "That was one process," Rohlik CRO Olin Novák said of the first result. "We're now running dozens."